Allowing or stopping one of Claude's browser actions takes a single boolean, and a yes has a limited scope. It covers what the most recent state report said about the page, while the live page may have moved on by execution time. In Anthropic's browser toolset (beta, for Python and TypeScript), the boolean is the return value of the `confirm` callable: Python code returns `True` to run the call and `False` to refuse it, and TypeScript code returns `true` or `false`.